**Claude Desktop 5.11492.0 and Claude Desktop exports**

Claude Desktop 5.11492.0 is the version to reach on any new computer that a user moved to with a Claude Desktop export, and the update belongs before the configuration change from a cloud provider to Claude Enterprise. Releases earlier than 5.11492.0 leave three things from the export out of the migration: its scheduled tasks, its projects that have no sessions, and the project instructions that the user accepted.